`anthropic[vertex]` adds support for Claude Models on Google Cloud (Google managed) to the Anthropic Python SDK. It is one of two Google Cloud extras, and the dividing line between them is who manages the offering. The other extra, `anthropic[google_cloud]`, is the one for Claude Models on Google Cloud (Anthropic managed).

```bash
# Google managed
pip install "anthropic[vertex]"

# Anthropic managed
pip install "anthropic[google_cloud]"
```